Hana's weather-data MCP connector has been escalated for further review in the Claude directory, and this round is taking longer than her first approval did. She suspects something has broken.

A longer wait fits how Verified review works. The default path for a submitted MCP server is an automatic scan for policy compliance followed by approval as a Community connector. Verified review is higher touch and slower than that, and in it Anthropic's reviewers run a functional test of each tool.

Hana can use the time to recheck what a functional test would reveal. Each tool must return a successful response when given valid parameters. Invalid input should produce an actionable error message and not be silently accepted, and responses should stay reasonably sized for the task.